The outcome grader, which does the grading for outcomes in Claude Managed Agents, has neither `web_search` nor `web_fetch`. An agent may have both tools set to `"enabled": true` in the `configs` array of `agent_toolset_20260401`, with `allowed_domains` or `blocked_domains` lists, and the grader still runs without them. It cannot search the web or fetch a URL through those tools.